**Install, browse, upload, or use GitHub**

A user who wants to add a specialist package to Claude has several routes. One is installing straight from within Cowork; another is looking through the whole collection on Anthropic's website; a third is uploading a homemade plugin, which Plugin Create can be used to build. Developers have GitHub as a further option. These routes apply to Cowork plugins, bundles of skills, connectors, slash commands, and sub-agents, including the open-source set that Anthropic released.